A market-analysis app in Go showed code output reliably until its developer added web search. Now some runs display nothing, since the type switch handles only `BashCodeExecutionToolResultBlock`.

The output is arriving under another type. A tool's `AllowedCallers` can list code execution, and `web_search_20260209` and later do so by default. When another tool in the request has that listing, the Anthropic Go SDK can deliver code execution output as a `CodeExecutionToolResultBlock`. It has the same `Content.Stderr` and `Content.ReturnCode`, and it has `Content.Stdout` unless the result is encrypted. A second case fixes the app:

```go
case anthropic.CodeExecutionToolResultBlock:
    switch b.Content.Type {
    case "code_execution_result":
        fmt.Println("stdout:", b.Content.Stdout, "exit:", b.Content.ReturnCode)
    case "encrypted_code_execution_result": // no readable stdout
        fmt.Println("exit:", b.Content.ReturnCode, "stderr:", b.Content.Stderr)
    default:
        fmt.Println("error:", b.Content.ErrorCode)
    }
```

The original case stays, because either block type can appear.